When a test fails against her Rust SDK for the Model Context Protocol (MCP), Hana wants to know which part of the specification she broke without searching for it by hand. She would also like to see how much of a given proposal the tests cover.

SEP-2484 (created 2026-03-27, status Final) addresses both wishes through the format of its traceability file, the `sep-NNNN.yaml` file in the MCP conformance repository that maps a SEP's normative requirements to conformance checks. Because the file is structured data, tooling can link a check failure back to its specification section, and the conformance CLI can report coverage per SEP. The file carries a `spec_url`, and each tested row pairs a `check` name such as `sep-1234-bar-absent` with its requirement `text`, here "MUST NOT send `bar` before initialization".